**What makes eval feedback "actionable"? People use the word constantly, and I can't tell whether my notes on our Claude app's eval qualify.**

Specificity decides it. Compare two findings about the same problem:

- "Case 14's expected answer looks stale - the library changed its default in v3"
- "some labels may be stale"

The first names a case (14) and a cause (a default that changed in v3), so the eval's author can open that case and check the claim. The second names neither, which leaves the author without a place to start. Test each of your notes the same way: does it point to where the problem shows and say why you suspect it?